Revoking an App Attest app integration stops a compromised or retired iOS or macOS app from calling the Claude API. The action is permanent and covers every bundle ID in the integration. Outstanding tokens are revoked, and devices can no longer request new ones. To restore access, the developer creates a new app integration in the Claude Console and updates the app to use the new integration's client ID.